Zero disables one worker limit and negative one disables the other, so it helps to know which is which on the `ant` CLI worker for self-hosted Claude Managed Agents (beta). Waiting on an idle session with no timeout, in place of the default `60s`, takes `0`, given to `--max-idle`. Running tool calls with no concurrency cap, in place of the default `1`, takes `-1`, given to `--max-concurrent-calls`. If your poller uses an `--on-work` script, set them on the `ant beta:worker run` command that the script starts.